**The preflight runbook of the Zoom plugin's `general` skill**

Anthropic's knowledge-work-plugins repository on GitHub has a partner-built folder, and in it is the Zoom plugin, a Claude plugin for planning, building and debugging Zoom integrations. The plugin is organized into skills, and one of them, `general`, acts as the routing hub for cross-product intent selection. It is where a request that could involve several Zoom products gets directed to the right product skills.

Alongside that skill sits `skills/general/RUNBOOK.md`, titled "General Skill 5-Minute Preflight Runbook." It is meant to be used before deep debugging, and before troubleshooting an integration that spans multiple Zoom products. The file is an operational convention that is recommended rather than a required skill file; the entrypoint of the skill is `SKILL.md`.

Its first check concerns routing: each use-case should link to the correct product skill chain. A later check fixes the order in which an integration is worked out:

1. Pick the product path (`REST`, `Meeting SDK`, `Video SDK`, `Apps SDK`, `Phone`, `Contact Center`, etc.).
2. Map the auth flow and the required scopes.
3. Define the event model (`webhooks` or `websockets`) and correlation IDs.
4. Validate the deployment model and operational monitoring requirements.

Three quick probes come later in the runbook. The first asks whether the routing matrix still points to `SKILL.md` files that exist. The second asks whether use-cases include at least one concrete implementation chain. The third asks whether the guidance on OAuth and scopes matches the current Zoom Marketplace app model.